Ben's server file lists several MCP (Model Context Protocol) servers, and his nightly script should query only the one named `billing`. His workaround was a trimmed copy of the file containing that single entry.

The MCP Inspector's `--server <name>` flag picks one named server out of a catalog or config file, but it selects only in the CLI client:

```bash
mcp-inspector --cli --config ./servers.json --server billing --method tools/list
```

The other two clients treat the flag differently. The web client accepts `--server`, ignores it with a note, and lists every server in the file. The TUI (terminal user interface) does not define the flag at all, so passing it causes an unknown-option error; there, Ben chooses the server interactively. His script therefore needs `--cli` at the start, since the launcher defaults to the web client.